The settings file was updated and the server restarted, but the files on a used-book exchange's web host didn't change. Services verifying its agents' tokens still found the old key list and the old key location.

Self-hosted Claude Managed Agents has two agent identity settings that must also be given to `export-issuer`, whose files you publish on your web host.

`agent_identity.published_key_files` lists paths of extra PEM public keys for the key set. Those keys reach the web host only after the list is passed to `export-issuer` and its files are published again.

`agent_identity.jwks_uri` is the URL that the issuer's discovery document gives for the key set. It defaults to `<issuer>/.well-known/jwks.json`. Set it only when the key set is hosted somewhere other than under the issuer URL, and hand the same value to `export-issuer`. After each key change, update the key set at every URL serving it.